**Sessions are sandboxed, so agent code can't touch my cloud permissions, can it?**

*I run self-hosted Claude Managed Agents on Docker Compose. My plan was to grant the host's cloud role access to the storage bucket and call it done.*

That assumption doesn't hold on Docker Compose. Code running in a session could take the host's cloud role, and if that role opens the bucket, the code could reach every file in it. The bucket is your file store, the place where the Files API (in preview on self-hosted servers) keeps the contents of each file. Give the bucket its own credential and pass that credential to the server, rather than relying on the host's role.